**Is there a Python SDK method like `agents.unpause()` for self-hosted Claude Managed Agents? I can't find one.**

There isn't one. The SDK and the `ant` CLI have no method for pausing an agent, so pausing and unpausing are plain HTTP requests:

```bash
curl "$ANTHROPIC_BASE_URL/v1/agents/agent_local_011CYm1BLqPXpQRk5khsSXrs/unpause" \
  -sS \
  --fail-with-body \
  -X POST \
  -H "x-api-key: $ANTHROPIC_API_KEY" \
  -H "anthropic-version: 2026-10-21" \
  -H "anthropic-beta: managed-agents-2026-04-01"
```

Substitute your agent's ID. Here `x-api-key` carries the server API key. With a single sign-on token, send `Authorization: Bearer $ANTHROPIC_AUTH_TOKEN` in place of that header. The response is the agent, with `status.type` set to `active`.

Keep the host as `$ANTHROPIC_BASE_URL`, your own server. If you copy an example that targets `https://api.anthropic.com`, you send your token or server key to Anthropic.